The audio and video entries of `ZoomVideoSDKErrors` in the Zoom Video SDK for Windows come as two pairs. Audio errors use 4001 and 4002, and video errors use 5001 and 5002. A separate entry, `ZoomVideoSDKErrors_Dont_Support_Multi_Stream_Video_User`, has the value 7001 and is the last one in the enum. The values are listed in the Windows API reference of the partner-built Zoom plugin (anthropics/knowledge-work-plugins).

```cpp
// Audio/Video errors
ZoomVideoSDKErrors_Session_Audio_Error = 4001,
ZoomVideoSDKErrors_Session_Audio_No_Microphone = 4002,
ZoomVideoSDKErrors_Session_Video_Error = 5001,
ZoomVideoSDKErrors_Session_Video_Device_Error = 5002,

ZoomVideoSDKErrors_Dont_Support_Multi_Stream_Video_User = 7001,
```